**I've started keeping three or four Claude Code sessions going at once, and I keep forgetting which one is stuck waiting for me. Is there anything built in for this?**

Yes. Agent view in the Claude Code CLI was built for that situation. From one screen you can run several Claude Code sessions in parallel, send them to the background, and see which ones need you. Anthropic's stated aim for the feature is to make it easier to run multiple sessions side by side without losing track of them. It was announced on May 11, 2026 as a research preview, and you can open it from the command line:

```
claude agents
```